**Showing each participant's video with a name label**

To pair a participant's video with a name in a `@zoom/videosdk-react` app, the player and the label go together in one tile element, which uses `participant.userId` as its React key:

```tsx
<div key={participant.userId} className="video-tile">
  <VideoPlayerComponent user={participant} />
  <div className="participant-name">{participant.displayName}</div>
</div>
```

One such tile is produced for each entry in the list from the `useSessionUsers()` hook. In the complete example of the Zoom plugin (anthropics/knowledge-work-plugins), the whole set of tiles sits within the container that must wrap all video players, `VideoPlayerContainerComponent`.